**We use test sessions in Checkly a lot. Am I right that the Claude plugin has dedicated tools for those, separate from the regular check result tools?**

Yes. Checkly MCP, Checkly's official MCP server listed in the Claude marketplace, has five tools for test sessions. `get-test-session` concerns the session itself, while `list-test-session-results` and `get-test-session-result` concern its results. The result assets are handled by `list-test-session-result-assets` and `fetch-test-session-result-asset`. These are distinct from the tools for check results, which have parallel names such as `list-check-results`, `get-check-result` and `fetch-check-result-asset`. The marketplace listing names test sessions both among the things an agent can inspect and among the reasons to use the server.